**`behavesAs` and the 1 MB skill scanning limit**

`behavesAs`, set on an `inferenceModels` entry in Claude Desktop on third-party (3P), lets an unrecognized model ID qualify for the 1 MB text limit of skill scanning. That limit otherwise needs an ID that providers use, such as `claude-opus-5-5` or `us.anthropic.claude-sonnet-5-5`. For a gateway alias or an Amazon Bedrock application inference profile ARN that routes to a model that allows larger skills, use the matching value: `claude-opus-5-6`, `claude-opus-5-5`, `claude-sonnet-5-6`, or `claude-sonnet-5-5`. The setting also changes how sessions on that ID behave. `anthropicFamilyTier` has no effect on the size limits.